`Anthropic.APIError` decides what the Claude Managed Agents (beta) TypeScript reference custom tool loop retries while connecting: only such errors with status 408, 409, 429, 5xx or no status. The rest are thrown. Failures while reading an already open stream are different and always lead to a reconnect, because some runtimes raise their own error when a stream times out.

```typescript
} catch (error) {
  if (!(error instanceof Anthropic.APIError)) throw error;
  const status = error.status ?? 500;
  if (status < 500 && ![408, 409, 429].includes(status)) throw error;
  console.log(`Connecting failed, retrying: ${error}`);
} finally {
  stream?.controller.abort();
}
await sleep(1000);
```